**Fixing `Unable to locate credentials` on an AWS-backed SSH connection**

Yusuf runs infrastructure for a small online shop. His SSH config reaches a server through a `ProxyCommand` that runs the `aws` command, and his shell exports `AWS_CREDENTIAL_EXPIRATION`. Claude Desktop on his Mac fails with `Unable to locate credentials`, so he has been doing remote work from a terminal instead.

On macOS and Linux, a shell that exports that variable, `AWS_SESSION_TOKEN`, or `AWS_SECURITY_TOKEN` doesn't pass its AWS credentials, `AWS_REGION`, or `AWS_PROFILE` to the `ProxyCommand` in Claude Desktop. The remedy is a named profile:

1. Add `--profile` and a profile name, for example `--profile shop-ops`, to the `aws` command inside the `ProxyCommand`.
2. Make sure that the profile in `~/.aws/config` sets a region.
3. Make sure that the profile gets credentials without input from him, such as with `credential_process`.

These steps also fix `You must specify a region`.